An online mastering service deletes everything before a conversation summary as soon as one appears. A musician's album render finished shortly after such a cleanup, and delivering its result returned a 400 error.

On the Claude Messages API, messages before a `compaction` block (from the `compact_20260112` edit) can normally be dropped. Async tools add an exception. A call was still running at the block if its latest result before the block has `status: "running"`. In that case, keep the messages even after the call ends: without them, a request with a later result of that call returns a 400 error.

Cleanup becomes safe at a later `compaction` block that has a summary and at which no call was running. All messages before that block can then go, which also undoes any `tool_addition` or `tool_removal` block among them. Requests that send `thread` have separate limits.